**`can't be used` in a Claude Desktop remote server log**

A `remote-server.log` line about the time limit file that contains `can't be used` means `/etc/claude-desktop-ssh/settings.json` on the Linux SSH host has to be fixed. That file holds the unattended time limit for Claude Code engines (Claude Desktop 6.6395.0 or later). It must contain a whole number of minutes without quotes, be owned by root along with every folder above it, be readable but not writable by other accounts, and not sit on a network share. Until root fixes it, remote servers on the host start no new engines.